Passing the initial screen, needing more information, and hitting a disqualifier are the only outcomes available when Claude screens an invention disclosure with Anthropic's IP Counsel plugin. A pass means that a prior-art search and review by a registered practitioner are warranted, and the verdict "patentable" is ruled out. Doubtful points are to be flagged, with the decision left to a registered patent attorney or agent. The skill that sets these limits is `invention-intake` in the ip-legal plugin of anthropics/claude-for-legal.